Large Go module downloads can fail for Claude when a Google Cloud connection in Claude Tag's federated agent access covers `storage.googleapis.com`. Go's default module proxy sends those downloads to a signed URL on that host, where Google checks the connected identity's access in place of the signature (current behavior, may change). The remedy is a module mirror of your own that never redirects to Cloud Storage. Allow its host, then point Go at it in the channel's environment variables through `GOPROXY`.